**I size `max_tokens` to the length of the answer I expect from Claude. Thinking is counted separately, right?**

It isn't. In the Messages API, thinking (the reasoning Claude does before it answers) counts toward `max_tokens`. One limit covers both the thinking and the reply, so a value sized only for the visible answer may be too tight.

This is easy to overlook because the thinking text is hidden by default, so you don't see what used the tokens. Set `max_tokens` with space for the two parts together. As an example, a Python SDK request to `claude-opus-5-6` might pair `thinking={"type": "adaptive"}` with `max_tokens=16000`, even for a short question about whether a discount or a coupon should be applied first.